A passing `breaking-changes` job sits on a pull request to the Anthropic Terraform provider, and a reviewer named Hannah has to decide how much weight to give it. She wants to know which kinds of problem the job might miss.

That job runs tfcompat, a check that builds the provider from the base and the head of a change and runs Terraform's validate and plan on the same configurations under both. The check has limits, and they are documented. In the anthropics/terraform-provider-anthropic repository, `tools/tfcompat/README.md` explains how tfcompat works and what it cannot detect. Hannah can read that file to learn the mechanics of the comparison and to see which breaking changes fall outside its reach, then look for those herself as she reviews the pull request.